**Q: Hi! I found two Zoom scopes with `local_recording` in the name for webinars and can't tell them apart. What does each one do?**

A: They lead to the same API and differ in whose token information they reach. The classic OAuth scopes reference in the partner-built Zoom plugin (Anthropic's knowledge-work-plugins repository) says that `webinar_token:read:local_recording` "allows an app to view a user's local recording webinar token information". The admin form, `webinar_token:read:admin:local_recording`, "allows an app to view an account's users' local recording webinar token information". So the first concerns a user, and the second concerns an account's users. Each scope has one associated API, Get a webinar's join token for local recording.